**Async tools: compatibility with parallel tool use**

Async tools are a Claude API feature for custom tools that take minutes: the application answers the call at once with a `tool_result` whose `status` is `"running"` and sends the outcome later. They work together with parallel tool use, in which Claude calls several tools in one response, and some of those calls can be async. The feature needs a model that supports async tools, a tool loop of your own, and the wait tool (`wait_20261101`) in `tools`. Only calls to custom tools that the request defines qualify. Server tools, MCP connector tools and Anthropic-schema client tools such as bash cannot be async.